Fourteen days is the window Claude uses when checking company news before a call, with the query `"[company name]" news` aimed at funding, launches, leadership changes, layoffs and partnerships. A second query, `"[full name]" "[company name]"`, finds an attendee's recent articles, posts, talks or podcasts. Big findings like a new funding round or major hire earn a place in the Signal Highlights part of the prep, while lesser ones get a brief mention. Both searches come after the Common Room research and merely add recency to it, under the Common Room plugin's call-prep skill.